**When is it safe to execute a strict tool call that I'm streaming from the Claude API? My loop runs anything that looks like a tool block and appends it to the history.**

Both habits need a check. In a streamed strict tool call, the call's content block can stay open with its input cut short. Seeing the block is therefore no proof that the arguments are complete. Wait for the response's stop reason, and run the tool only when it is `tool_use`. If a block was left open, keep it out of your next request instead of sending it back with the rest of the conversation. A strict tool's input can also come in larger parts or all at the end, even with fine-grained tool streaming (`eager_input_streaming`) enabled.